**From a chatbot question to a list of similar MongoDB documents**

Finding articles that resemble a user's question takes three moves in the Claude Cookbook's Python RAG tutorial for Claude and MongoDB (March 2024). First, the text becomes a vector through the VoyageAI-backed helper `get_embedding`. Next, a MongoDB aggregation pipeline is assembled: a `$vectorSearch` stage does the similarity search, and a `$project` stage formats what comes back. Last, the pipeline is executed and the database cursor is turned into a Python list:

```python
query_embedding = get_embedding(user_query)
# pipeline is a list holding the $vectorSearch and $project stages
results = collection.aggregate(pipeline)
return list(results)
```

All three moves are wrapped in one function, `vector_search(user_query, collection)`.